Blackthorn Forge MCP, Blackthorn's MCP server that connects Claude to Salesforce event data, has a stated audience. Blackthorn's Claude marketplace listing describes it as "Built for planners, marketers, and ops teams running events on Blackthorn's Salesforce-native package." All three groups share one condition: their events run on that Blackthorn package, which lives natively in Salesforce.